Subtitle files for a film festival are translated by Claude Opus 5.6 into JSON, about 4,000 tokens each. The developer capped replies just above that size and put a proxy in front that drops any connection quiet for 20 seconds. Some files arrive truncated, and some connections die.

Both settings are too tight for structured outputs, the Claude API feature that holds replies to a JSON schema. Output that isn't returned can count toward `max_tokens`, so allow about twice the expected output: roughly 8,000 here. A `stop_reason` of `"max_tokens"` signals that the JSON may be incomplete.

Streaming needs slack as well. Structured outputs stream in larger pieces, and during a long pause pings can be 30 seconds apart. The proxy's idle timeout, and the client's, should sit above 30 seconds.